**Q: As admin I pushed `"preset": "standard"` under `sandbox.credentials`. But surely a developer can just disable filesystem isolation in their own Claude Code settings and read everything anyway?**

They can't. Once managed settings, the ones your organization deploys, set `sandbox.credentials.preset` to `"standard"`, the `filesystem.disabled` setting can be turned on only from managed settings. A developer's own settings files cannot enable it.

```json
{
  "sandbox": {
    "credentials": {
      "preset": "standard"
    }
  }
}
```

The `"standard"` preset hides common credential locations such as `~/.ssh` and `~/.aws` from sandboxed commands, and the key requires Claude Code v2.1.341 or later. Keep in mind that `filesystem.allowRead` can still open one of those locations, and some Claude Desktop sessions leave them readable regardless.